Priya maintains a meeting captioning tool, and her logs show workers lingering after a user turns captions off. They sit there until Zoom reports that the stream stopped or the connection breaks. She would prefer her app to end things at a moment it picks. The RTMS connection reference in the Zoom plugin, part of Anthropic's knowledge-work-plugins repository, recommends graceful stream closure for that need. Her backend sends `STREAM_CLOSE_REQ` over the signaling WebSocket, the control channel of an RTMS stream. The reference says to use it when an app wants deterministic teardown instead of waiting for a stop webhook or a socket failure. The reply to watch for is `STREAM_CLOSE_RESP`, after which normal shutdown and cleanup take place.